After a conference, an investor relations associate has a messy list of chores. He needs to look up whether a backer is already on file, enter two people he met, change the details of a deal, and fill out a thin company profile. His firm keeps all of this in the Carta CRM, and he wonders whether one tool covers every item.

The Carta CRM plugin in the Claude marketplace does. It supports four actions, which are search, add, update and enrich, across six kinds of records: investors, companies, contacts, deals, notes and fundraisings. His chores map onto these directly. He searches investors for the backer, adds the two contacts, updates the deal and enriches the company. He makes each request conversationally, and the plugin works via the Carta CRM MCP Server. Notes and fundraisings are covered by the plugin too.